# Fixing "claim code is invalid, expired, or already used" in Claude Tag

The console message that a claim code is invalid, expired, or already used appears when you paste a Claude Tag pairing code on the setup page and it can't be redeemed. The fix is a new code: ask the Slack admin to send `@Claude connect` again, then paste the fresh code right away, because codes expire 15 minutes after Claude posts them. You don't need to reinstall the app.